# Delegation and authority in Claude Code

Claude Code can spread work across several agents and several sessions. Releases 2.1.166 and 2.1.172 extended how far work can be handed off and limited what a handed-off message can authorize.

Depth came in 2.1.172. A sub-agent, meaning an agent spawned to handle work for the one that launched it, gained the ability to spawn further sub-agents, with a limit of 5 levels.

Authority was addressed earlier, in 2.1.166, which hardened cross-session messaging. `SendMessage` relays messages between Claude sessions, and a message that arrives this way from another session no longer carries user authority. Two results follow. The receiving session refuses relayed permission requests, and auto mode blocks them.

Permission rules changed in 2.1.166 as well. Deny rules, which forbid tools by name, began accepting glob patterns in the tool-name position, so that `"*"` denies every tool. Allow rules did not get the same latitude and reject non-MCP globs. An unknown tool name in a deny rule produces a warning when Claude Code starts.

Work that runs away from the local machine has its own conditions, and 2.1.172 adjusted how two of them are presented. The `ultra` option of `/code-review` is a cloud review that requires a claude.ai account. It now stays visible to a user who isn't signed in, along with an explanation of that requirement. Claude Code also stopped promoting `/loop` in remote sessions, where pending loops don't keep the container alive.